**`strict: true` and `output_config.format` under customer-managed keys**

`strict: true` on a tool and `output_config.format` on a Messages API request are the two structured outputs settings to check when migrating from Claude Opus 5 to Claude Fable 5.2. In an organization with customer-managed encryption keys (CMEK), Claude Opus 5 supports structured outputs and Claude Fable 5.2 does not. Take both settings out of every request that such an organization moves to `claude-fable-5-2`. The application's own code then has to validate what the model returns.